# The MCP OAuth credential as the Claude API returns it

Claude Managed Agents (beta) stores credentials in vaults. When the Claude API returns a vault credential, its `auth` field has one of three forms, and `auth.type` says which. The value `"mcp_oauth"` means OAuth details for an MCP server, `"static_bearer"` means static bearer token details for an MCP server, and `"environment_variable"` means details of an environment variable credential. The OAuth form is the one with a `refresh` object nested inside it.

At its top level, the `mcp_oauth` form gives `type` and `mcp_server_url`, the server the credential authenticates against. Two more members are optional. `expires_at` is the RFC 3339 moment when the access token expires, and it is absent if the expiry isn't known. `refresh` holds the refresh configuration, if the credential supports token refresh. The access token supplied at creation does not come back.

Inside `refresh` are the settings for obtaining a new access token: `client_id`, the OAuth client ID; `token_endpoint`, the URL used for refreshing; and `token_endpoint_auth`. Two optional members may follow, namely `resource`, an OAuth resource indicator, and `scope`, the OAuth scope for the refresh request. No `refresh_token` is listed among them.

The innermost object, `token_endpoint_auth`, is reduced to a single `type` that names how the client authenticates at the token endpoint:

| `type` | Meaning |
|---|---|
| `"none"` | The endpoint requires no client authentication. |
| `"client_secret_basic"` | Client credentials go by HTTP Basic authentication. |
| `"client_secret_post"` | Client credentials go in the POST body. |

The last two methods take a `client_secret` in the create request, and the response omits it.